**Q: My understanding is that /goal in Claude Code is meant for when I can already say what "finished" means. Correct?**

Correct. In the summary of the Claude Code article "Loop engineering: Getting started with loops," the goal-based loop is the one to use when you know what done looks like, and `/goal` is the command that goes with it. The piece you hand off is the stop condition. The article's own example states a target and a limit:

```
/goal get the homepage Lighthouse score to 90 or above, stop after 5 tries.
```

The loop ends once the goal is met or the maximum number of turns is reached.